**A pinned rule that covers more than one channel**

Jonas, a cloud administrator at a multinational manufacturer, limited access to a Google Cloud dataset by naming a single public Slack channel's Claude identity in his rules. Now the channel's owners plan to share it with another workspace in the company's Enterprise Grid, and he wants to know what that does to his restriction.

In Claude Tag, after a public channel is shared inside an Enterprise Grid, other sessions can use its agent ID, such as sessions in other public channels shared the same way. A Google Cloud rule pinned to that agent's subject accepts tokens from all of them, not just from the one channel.

Sharing can also change the channel's agent ID, in which case the attribute condition, IAM grants and VPC Service Controls rules naming it need updating. Jonas weighs both effects before pinning rules to the shared channel's subject.